**Two conditions for `CORS requests are not allowed for this Organization`**

This message opens a particular 401 from the Claude API, and it arises when two conditions hold together. First, the request includes an `Origin` header, which browsers add. Second, a setting on the organization or the workspace blocks requests sent directly from a browser. Although the status is 401, the message does not indicate a faulty credential, and the request needs to be sent from your own back end.